**Writing a raw HTTP client for `claude.googleapis.com`. Since it's a Google host, I expect a special streaming URL and the model in the path. Correct?**

No, that describes the other offering. `claude.googleapis.com` serves Claude Models on Google Cloud (Anthropic managed), and its requests are formatted exactly like Claude API requests:

* The endpoints are Claude API endpoints, in the form `/v1/{endpoint}`.
* `model` goes in the request body.
* The API version travels in the `anthropic-version` header.
* Streaming is switched on with `"stream": true` in the body.

The URL is the part that looks new. It contains your workspace ID and finishes with a Claude API path such as `.../invoke/v1/messages`. A model in the path and a separate `:streamRawPredict` endpoint belong to Claude Models on Google Cloud (Google managed).